Anchoring ground truth is a practice Anthropic's data team recommends for offline evals of analytics agents in its June 3, 2026 article. It offers three ways to do it: pin every eval to a snapshot date, write the eval against a stable fact table, or have the grader judge the agent's query instead of its number. The reason is that an eval written against live data goes stale the moment the underlying number moves. The team also advises wiring the suite into CI so a PR touching a dependency re-runs the affected evals.